**Q: Claude keeps asking me to approve every single action on one website in the built-in browser. The site isn't blocked. I'm on Claude Desktop 3P. Can my admin stop this?**

One possible cause is Anthropic's site safety check, which flags some sites for confirmation instead of blocking them. Your organization's site policy, `builtinBrowserDefaultDomainPolicy`, decides how Claude treats those flagged sites.

Under the default `allow` policy, Claude asks you before each of its actions on a flagged site. Under `block`, where Claude opens only listed sites, your admin can put the site in `builtinBrowserAllowedDomains`, and Claude then works with it without asking before each action.

This covers flagged sites only. A site that the safety check blocks stays blocked to Claude even when it's on the allowed list.